Cache writes and cache reads are billed separately when prompt caching is used with Claude Opus 4.6. A write is priced by its duration: the 5-minute cache write costs $6.25 per million tokens (MTok), and the 1-hour cache write costs $10 / MTok. A cache read costs $0.50 / MTok, or 10% of the model's $5 base input price. That percentage does not hold for every Claude model, as some have lower read rates.